Two rules come with `org:billing_attribution`, the deprecated scope that older OAuth apps can have in Linked billing, a Claude Platform beta for charging Claude usage to a customer's own Claude organization.

- **Request it by itself.** A pushed authorization request that pairs it with `billing:attribution` or with `offline_access` gets `invalid_scope`.
- **Treat removal as permanent.** After you remove it on the app's **Permissions** tab in the Claude Console, you can't add it again.